**The sign-in click as the consent moment**

No Zapier action for an app can run until the business owner has signed into that app, and the sign-in takes place on Zapier's page, not in the conversation. The build-connector skill in Anthropic's small-business plugin therefore regards the owner's click as the natural point of consent. The link being clicked is an auth URL, named `connectAuthUrl` in Zapier's own error text. It comes back when the app has no connection yet and Claude passes the app's `selected_api` value to `manage_zapier_connections`.